The batching nudge for Claude Fable 5.1, a sentence asking the model to request independent tool calls together, is sent as a turn-scoped system message: a system entry that the Claude API clears once a later user message exists. Append it every time tool results go back, after the user message that carries them. The beta header `mid-conversation-system-clear-at-2026-08-21` is required. In Python, with `tool_results` holding the turn's results:

```python
BATCH_NUDGE = (
    "First privately list what you need next; then request every item "
    "that doesn't depend on another's result in this one response."
)
messages.append({"role": "user", "content": tool_results})
messages.append(
    {"role": "system", "content": BATCH_NUDGE, "clear_at": "next_user_message"}
)
```